Four `aws_s3_bucket_inventory` resources in the Enterprise Frontier Safeguards (EFS) Terraform setup file create S3 Inventory reports for the customer-held Amazon S3 bucket. `anthropic-slab` lists `slab/` and `anthropic-media` lists `media/`; both deliver to the prefix `inventory`. `anthropic-safeguards-slab` lists `safeguards-data/slab/` and `anthropic-safeguards-media` lists `safeguards-data/media/`; these deliver to `safeguards-data/inventory`. All four run on a `Daily` schedule, use the `Parquet` format, set `included_object_versions = "All"`, and write into the same bucket that they describe.